The number `-32020` is the one to return for header validation failures when building against the current MCP specification, even though the conformance tables of SEP-2243 show `-32001` throughout. The change came after that Streamable HTTP header proposal, created on 2026-02-04, had reached Final status: PR #2907 updated the error-code allocation and moved the code to its new value. Both numbers refer to the same error, `HeaderMismatch`.